**We want a pipeline to manage invites and API keys without a long-lived key. What are the catches with federation?**

Use a Workload Identity Federation rule whose `oauth_scope` is `org:admin`. The minted token gets full Admin API access, such as organization members, invites, workspaces, and API keys, apart from a few requests. There are three conditions to plan for:

1. The rule must target a service account with `organization_role=admin`.
2. An `org:admin` access token can only create or modify federation rules scoped to `workspace:developer` or `workspace:inference`.
3. The token cannot update an issuer that backs a rule with any other scope.

As an example, your pipeline could add a `workspace:inference` rule, but it couldn't modify a `workspace:manage_tunnels` rule or update the issuer behind one.